# Field reference: the `memory_store` session resource

A memory store (beta) is a collection of text documents that Claude Managed Agents keeps across sessions. This Python call attaches one; `client`, `agent`, `environment` and `store` already exist.

```python
session = client.beta.sessions.create(
    agent=agent.id,
    environment_id=environment.id,
    resources=[
        {
            "type": "memory_store",
            "memory_store_id": store.id,
            "access": "read_write",
            "instructions": "User preferences and project context. Check before starting any task.",
        }
    ],
)
```

If your code sets beta headers explicitly, session endpoints such as this one use `managed-agents-2026-04-01`.

**`type`** is `memory_store`, which marks the entry as a store.

**`memory_store_id`** takes the store's ID, which has the form `memstore_...`.

**`instructions`** is optional. It tells the agent how to use this store in this particular session, and the agent sees it next to the store's `name` and `description`. The text can be at most 4,096 characters long.

**`access`** is either `read_write` or `read_only`. Leaving it out gives `read_write`, so the value above only states the default. The filesystem enforces the setting. Writes to a `read_only` mount are rejected. Writes to a `read_write` mount create memory versions, the immutable records of each change, attributed to the session that made them.

**Warning about the default.** A writable store combined with untrusted input is a prompt injection risk. User-supplied prompts, fetched web content and third-party tool output can all carry an injection, and a successful one could plant malicious text in the store. Sessions that come later would read that text as trusted memory. Choose `read_only` for reference material, for shared lookups, and for every store the agent has no need to change.